**My agent leans heavily on tools. If Claude refuses while it's in the middle of a tool call, is server-side fallback ruled out?**

It isn't ruled out if the request also enables Resumable Messages, which is in beta on the Claude API under the header `resumption-2026-10-08`. When a request uses server-side fallback and enables Resumable Messages, a refusal inside a tool call can fall back to another model.

The other rules for that combination still apply to the response. Complete blocks from the model that refused stay in `content`, while an incomplete block doesn't, so remove it from whatever your agent displays.